Concurrent execution of Claude's tool calls, meaning that the application runs the calls from one Messages API response at the same time, is usually safe under two conditions: the tools only read data, and they don't depend on each other. Lookups of a project's status, a site's weather and a permit's state meet both. When tools change data, or must go in a set order, it might be better to run them one after another.